A sales call coaching product has a to-do card that reads only "hook up the furniture chain's bucket." The chain already has a linked workspace on Claude Platform, which is a workspace tied to one customer's user profile. The developer who picks up the card needs an order of work.

The task is turning on Enterprise Frontier Safeguards (EFS) in that workspace, which is possible as long as it isn't on Legacy zero data retention. It is done with the Admin API, using a credential that can attach storage, in three steps:

1. Check what changes when EFS turns on.
2. Attach the bucket, turning off Anthropic Human Review in the same request.
3. Attach the key, if the customer uses one.

Should the furniture chain use a key, no request may go through the workspace until step 3 is done, not even a test.